A startup making lessons for bicycle mechanics wants an animated explainer of a gear shifter. Its current workaround is a set of still photos with arrows drawn on top, and learners keep asking how the cable, spring and chain move together.

Claude Opus 5.6 fits this job in two ways. It can build 3D scenes, simulations, and animated explainers by writing code, and it can reason about how physical parts fit and work together. The developer can describe the shifter's parts, ask Claude Opus 5.6 to work out how they interact, and then ask for code that animates the mechanism. What the model produces is code, so the startup runs that code to display the scene or simulation in its lesson.